Choosing a language for a project that talks to the Claude API often depends on whether a library exists for it. A Ruby, PHP, Java, or C# codebase is covered, and so is one written in TypeScript, Go, or Python. Rust developers have an option too, with the caveat that it is in beta. These language libraries are the Claude API client SDKs.